Sending the request from a different workspace is the fix when a Legacy ZDR workspace gives only standard cyber safeguards because no data retention exemption (Anthropic's authorization to use Claude Mythos or Claude Fable models under Legacy ZDR) covers the program. The other workspace must meet two conditions. The Cyber Verification Program has to be turned on there, and the workspace has to use either Anthropic-managed storage or the beta Enterprise Frontier Safeguards.